**A data-analysis turn that pauses between server tool calls**

A spreadsheet-analysis product relies on server tools, which the Claude API runs itself. A long job returns `pause_turn` with one tool call still lacking a result, and the developer isn't sure whether to run that call or repair a partial block first.

On a request that enables Resumable Messages (beta, header `resumption-2026-10-08`), neither step is needed. A `pause_turn` response carries `stop_details.resumption` and has no incomplete block. The app resumes the turn with the token from that response:

```json
"resumption": { "type": "enabled", "token": "Er0BCkYIBxgC..." }
```

The API then runs each server tool call that has no result, apart from skipped calls.

There is one more value to track. If any response of the turn returned a `container` object, the app sends the latest container ID on every resuming request, so it should update its stored ID as responses arrive.